**Q: I'm writing a parser before I have access. What does the response look like when you fetch the default Claude Code managed settings?**

`GET /v1/organizations/claude_code/managed_settings/rbac_group_default` (Claude Code Managed Settings API, in beta, Claude Enterprise only) returns a `BetaClaudeCodeRBACGroupDefaultManagedSettings` object. It has three fields. `type` is always `claude_code_rbac_group_default_managed_settings`, `settings` holds the default settings document, and `updated_at` records when those settings last changed. A sample 200 response with placeholder settings:

```json
{
  "settings": {
    "foo": "bar"
  },
  "type": "claude_code_rbac_group_default_managed_settings",
  "updated_at": "2019-12-27T18:11:19.117Z"
}
```

Have your parser accept `null` for both `settings` and `updated_at`.